**Q: A user on a locked-down Mac added a brand-new server in Claude Desktop. No "trust this host?" question ever appeared, and the connection was refused. What could cause that?**

A: A blocked `claude-ssh-askpass` helper produces that result. On macOS and Linux with Claude Desktop 4.16336.0 or later, `ssh` displays its prompts through this helper program in the app. If the helper can't start, for example because an application allowlist blocks it, Claude Desktop has no way to ask the user to trust an SSH host key that isn't on record. `ssh` then refuses that host. To fix it, let Claude Desktop and `ssh` start the helper: `Claude.app/Contents/Helpers/claude-ssh-askpass` on macOS, or `claude-ssh-askpass` in the installation's `resources` folder on Linux.